**Pointing sandboxed tools at the user's own settings**

The author of a desktop coding tool embeds the Anthropic Sandbox Runtime as a library. On Windows (alpha), her users have the profile read grant, which makes files such as `.npmrc` readable, yet npm and git in the sandbox ignore those settings.

The cause is that a sandboxed process has its own profile, so a tool does not look in the user's by itself. This call returns the variables that point each tool at its file, for the files that exist:

```js
windowsProfileReadEnv(getWindowsProfileReadStatus({ srtWin }), yourEnv)
```

The variables are `NPM_CONFIG_USERCONFIG` (npm), `GIT_CONFIG_GLOBAL` (git 2.32+), `PIP_CONFIG_FILE` (read in addition to pip's other files), `MAVEN_ARGS`, `RUSTUP_HOME` and `CARGO_HOME`. `GIT_CONFIG_GLOBAL` replaces both global git files and is left out when the user already sets it.

The library sets none of them. Her code passes the ones it wants with the command's environment.